# TypeScript import paths for a Claude browser driver

An engineer on a web QA product wants Claude to click through customers' staging sites. He has been writing his own interfaces for what each browser action receives and returns, and he suspects the SDK already ships them.

It does. The beta browser toolset in the Anthropic TypeScript SDK exports them from two paths. `@anthropic-ai/sdk/helpers/beta/toolsets` holds `ToolError`, the error a URL policy throws to refuse an address, along with the result, options and context types. `@anthropic-ai/sdk/resources/beta` holds the input types that describe what Claude sends to each action.

```typescript
import {
  type BetaBrowserNavigateResult,
  type BetaBrowserToolsetOptions,
  type BetaScreenshotResult,
  type BetaToolsetCallContext,
  type BetaURLContext,
  ToolError
} from "@anthropic-ai/sdk/helpers/beta/toolsets";
import type {
  BetaBrowserLeftClickInput,
  BetaBrowserNavigateInput,
  BetaBrowserScreenshotInput
} from "@anthropic-ai/sdk/resources/beta";
```

He can use these to type his driver, the `BetaAbstractBrowserToolset20260801` subclass that operates the browser. `ToolError` is imported as a value because the code throws it.